**To save effort later, I was going to put a wildcard on `subject_prefix` in my Claude federation rule for Kubernetes. Any reason not to?**

Yes: in Claude API Workload Identity Federation, the rule should be as specific as the workload allows. A trailing `*` turns `subject_prefix` into a prefix match against the token's `sub` claim, so `system:serviceaccount:inference:*` matches all service accounts in the `inference` namespace. Use that only if every one of them should map to the same Anthropic service account. Otherwise pin the full value:

```json
"subject_prefix": "system:serviceaccount:inference:inference-worker"
```

Going wider is riskier still. `system:serviceaccount:*` matches every service account in the cluster, so any pod can obtain a federated Anthropic token.